# How to Have Claude Build a Folder for Your Work Context

A folder with files that Claude can reference lets you stop repeating your work, goals and preferences in each conversation. Claude can help create it.

**1. State the goal and ask for locations.** Send Claude a message such as this one:

> My goal is to ensure you have the context you need about my work, my goals, my preferences, etc. without me having to tell you every time. I would like to set this up as a folder structure that you have read and write access to. First, give me three different options for where we can create this folder.

**2. Pick a location.** A folder of this kind can be on your computer, on a connected third-party cloud drive, or in a Claude project. The choice affects how the files are read. Ordinarily Claude reads a file when the task needs it, but in a Claude project it can read all of the files in every chat.

**3. Get connection help if you chose the cloud.** To link a third-party cloud provider, ask Claude for a step-by-step guide on how to do that.

**4. Keep talking until the folders exist.** Ask any clarifying questions you have, and continue the conversation until Claude has set up a set of folders for you. Both you and Claude write the files that go in them.

**5. Accept an imperfect first structure.** The layout does not have to be exactly right at the start, since changing it later is very easy.